World Wide Technology (WWT) relied on manual quoting before it adopted Claude. Anthropic's case study says that even a routine quote took a sales operations advisor 20 to 30 minutes to assemble from supplier platforms and WWT's own systems, and each manual step was another chance for an error to reach the customer. Greg Schloemann, VP in WWT's AI Transformation Office, described selling hardware and software solutions to the largest accounts as "very complex and very customized when you're dealing with Fortune 100 customers."